**Q: We run two Anthropic organizations, and I was told each one needs a whole separate AWS account for its Enterprise Frontier Safeguards bucket. True?**

It isn't required. With customer-owned storage, the Enterprise Frontier Safeguards (EFS, beta) feature that keeps Sealed Safety Data in your own Amazon S3 bucket, one AWS account can contain several buckets, even when they belong to different Anthropic organizations.

The resources inside the account must stay separate, though. Every organization needs its own bucket and its own KMS key. Every bucket needs its own CloudFormation stack, or its own folder if you deploy with Terraform. Anthropic does recommend a dedicated account that holds only the one bucket and that no other Anthropic organization has used for customer-owned storage, so sharing is allowed but isn't the recommended layout.